**Q: The "Allow desktop extensions" switch shows as off in our Enterprise Admin Console, so the key is already set to false, right?**

Not necessarily. In Claude Desktop on third-party (3P), that switch corresponds to `isDesktopExtensionEnabled`, and it looks off while the key is merely unset. This holds in both the Enterprise Admin Console and the in-app configuration window. To actually set the key to `false`, turn the switch on, turn it off again, and save your changes.

Installed desktop extensions (`.mcpb` files) don't load while the key is `false`, which is its default. The explicit value matters for plugins: in Claude Desktop 20.10192.0 or later, leaving the key unset doesn't stop servers that plugins bundle as `.mcpb` or `.dxt` files, while setting it to `false` does.